`timedelta(seconds=60)`, passed as `read_timeout_seconds`, gives a Python MCP `ClientSession` a 60-second read timeout. A Claude Managed Agents (beta) self-hosted worker that wraps a Model Context Protocol (MCP) server as custom tools uses this so that a hung tool call ends as an error result and does not stall. `read` and `write` come from `streamable_http_client`.

```python
from datetime import timedelta
from mcp import ClientSession

ClientSession(read, write, read_timeout_seconds=timedelta(seconds=60))
```